No inbound connectivity from Anthropic is required to run Claude Code cloud sessions on your own infrastructure. Work arrives because a process inside your network asks for it: it polls `api.anthropic.com` over outbound HTTPS, reports setup progress and failures as events in the same direction, and shows that it is alive simply by continuing to poll. That process is the runner of a self-hosted environment, a public beta feature that is off by default and offered on Team and Enterprise plans.